A 79.1% second-month retention figure and a 60.2% free-to-paid conversion rate are the two business metrics that Anthropic's customer case study lists for a South Korean legal AI product. Both belong to SuperLawyer, the AI legal assistant that Law&Company runs on Claude to help lawyers with legal research and document preparation.